A design student named Elif uses claude.ai on the free tier. A classmate showed her QuickDesign working inside a browser chat, but when she tries the same thing the connector never appears for her.

QuickDesign's browser route is a remote MCP server that users add to claude.ai as a custom connector. According to the QuickDesign skill's troubleshooting guide, the likely reason a connector never appears is that claude.ai's custom-connector feature is plan-gated to Pro, Max and Team. The guide says free-tier users should use the CLI path, which is the `quickdesign` binary installed on their own machine.

Elif can install and set it up from a terminal:

```bash
npm install -g @quickdesign/cli
quickdesign init
```

The CLI works in Claude Code, Claude Desktop, terminals and scripts, and it uses the same QuickDesign identity and credit pool as the connector.